Uploading a document and preparing a document each have their own tool in one of the Claude marketplace's contract review plugins. The upload tool is `definely_upload_document`, and the preparation tool is `definely_prepare_document`. Their shared prefix gives away the plugin's name, Definely, whose 20 listed tools also cover document structure, defined and undefined terms, cross-references, vault search, and proofing and issues.